`/v1/organizations/plugins` is the collection path for plugins in the Claude Enterprise Plugins API: `GET` lists the organization's plugins and `POST` uploads a new one. Adding a plugin ID gives `/v1/organizations/plugins/{plugin_id}`, which supports three methods. `GET` looks up that plugin, `DELETE` deletes it, and `POST` chooses the version that members are served, which is how a rollback or a promotion is carried out.